# Worked Example: A South Island Road Trip with the Mapbox Connector

The Mapbox connector ties Claude to Mapbox, which says it provides location infrastructure for AI so that people can build agents and apps that understand the physical world through live maps, place search, routing and current location data. The connector's Claude marketplace listing includes this example prompt:

> Using the Mapbox connector, plan a five-day road trip around the South Island of New Zealand. Start in Christchurch, make a big loop of the island, and end back in Christchurch. Show each day as its own route, turn on 3D terrain so I can explore the map in 3D, and show an elevation profile when I click on a day.

The request breaks into four parts.

- **Length and shape:** The trip lasts five days and loops from Christchurch back to Christchurch.
- **Routes:** Every day appears as a separate route.
- **View:** 3D terrain is switched on for exploring.
- **Interaction:** Clicking a day brings up an elevation profile.

The trip is an instance of the route planning that the listing describes, where users can plan multi-stop trips, compare real drive times, and see how far they can get in a set number of minutes from any starting point.

A second example prompt applies 3D terrain to a hike, from the base of Mount Fuji to the summit. Clicking "Fly through" follows the trail upward, and the map otherwise rotates slowly around the mountain.

For an idea like either of these, the listing's suggested path is to explore it on an interactive map in Claude and then bring it to Claude Code, where it becomes something to run, share and launch.